`get_llm_text(path)` is the Python helper that the Claude Cookbook guide "Summarization with Claude" (published August 7, 2024) uses to turn a PDF into text ready for a prompt. It runs three functions in order: `extract_text_from_pdf` reads the pages with the `pypdf` library, `clean_text` tidies the result, and `prepare_for_llm` truncates it to an approximate token limit. The returned string is then inserted into the summarization prompt sent to Claude.

```python
def get_llm_text(path):
    extracted_text = extract_text_from_pdf(path)
    cleaned_text = clean_text(extracted_text)
    llm_ready_text = prepare_for_llm(cleaned_text)
    return llm_ready_text

text = get_llm_text(pdf_path)
```